Long conversations with running or late async results can still be compacted in the Claude Messages API, with one exception. If `messages` already hold a `compaction` block from compaction on demand, the threshold-based approach is rejected, and the `compaction` parameter stays unusable until each async call has been rewritten as an ordinary call with one final result. Where no such block exists, the option that works with async tools is the `context_management` edit known as compaction at a token threshold.